# Why successful responses don't prove that zero data retention still holds

Zero data retention (ZDR) is something a platform on Claude Platform can give an eligible end customer instead of Enterprise Frontier Safeguards (EFS). ZDR comes with separate terms and a separate workspace, yet the platform marks the customer's user profile with the very mark that EFS uses. One consequence is that a ZDR customer's standing is read from a field with EFS in its name: `programs.efs.status`, spelled `Programs.Efs.Status` in the C# and Go SDKs. The marking field is shared too. It is `policy_attestations`, or `policyAttestations` in Java and PHP and `PolicyAttestations` in C# and Go.

Anthropic can decline ZDR for a marked customer or withdraw it later. The ZDR workspace might keep answering that customer's requests with no error, so error monitoring can miss the change, and the status has to be tracked on a schedule.

Two results are easy to overlook because neither says `rejected`. The first depends on history: `pending` after an earlier `active` means that ZDR must stop. The second depends on time: the status is `active`, but the `data_retention_exemption` feature has stayed `inactive` for more than a few minutes. ZDR stops here as well, and the mark stays in place, since removing it would end the customer's EFS approval.

Stopping ZDR has a precise meaning. The customer's requests for models under the platform's ZDR terms move to 30-day retention. Polling is not the only trigger for that move. Some refusals never show in the status, so the platform makes the same move whenever Anthropic tells it to.